**Q: I entered my OAuth client in the Claude developer portal with Anthropic holding the secret. So every connection to my listing uses it now, right?**

Not every one. Some connections to a Claude directory listing, such as older ones, don't use the client you entered. They use a client entered by an admin in the user's organization, or one Anthropic set up for your server's URL, if either exists.

When neither exists, those connections rely on your server's own registration through Dynamic Client Registration (DCR) or a Client ID Metadata Document (CIMD). If there is no organization or Anthropic client and your server supports neither DCR nor CIMD, sign-in fails for those connections.